**Why a session-writable file cannot remove Claude Code's security mod**

A file that a session can write as easily as its environment can is allowed to add a hold but never to lift one. Claude Code applies this in Cowork cloud sessions that ask their organization for its managed settings: any `prependPlugins` list present there, naming the plugins seated above a person's own, can only have come from a file in the session's container. Leaving the organization security mod off that list would lift a hold, so the omission does not unseat `sec-default`.